Mei, a platform administrator, is reviewing a colleague's prototype before it goes live. The prototype was copied from the Claude Cookbook data analyst tutorial, and she wonders why a tool that only charts sales figures has been given access to the outside network.

The line in question sits in the Python config of the Claude Managed Agents environment, the reusable container spec that each session runs in:

```python
"networking": {"type": "unrestricted"},
```

The tutorial uses this value for one reason: it lets the agent load the plotly charting library from its CDN. The side effect is much wider than that need, because `unrestricted` lets the agent reach anywhere on the internet. For production the setting should be a host allowlist instead. Mei's review note therefore asks her colleague to replace `{"type": "unrestricted"}` with a host allowlist before the analyst agent is deployed.